**Help desk thread: "Can we just add the CA back?" (Claude Enterprise MCP tunnel)**

**Request.** During a check of our MCP tunnel in Claude Enterprise, we saw that our own certificate authority (CA) was revoked. Calls through the tunnel are failing. Would adding the CA again fix it?

**Reply.** The failures are expected. From the moment a CA is revoked, requests fail on each install that still uses it. Two actions end that: an Owner adds the CA again, or you replace it. Could the CA's private key have been exposed?

**Request.** Possibly. The `data/` directory on our Docker Compose host might have been copied.

**Reply.** Then never add that CA again. Replacement is the only way to get requests working. Possible exposure of a CA's private key, or of the `data/` directory that can hold it, is also a reason to respond to a compromise, and that response replaces the tunnel with new tokens and a new CA.

**Request.** For future checks, what if the CA was revoked and no key exposure is suspected?

**Reply.** The Owner's comparison has two cases, and you follow only the first that applies. The first is an unknown certificate or token, meaning one that no cluster or host uses and no Owner recognizes. If you find one, that case governs even when your CA is also revoked. The second case is your revoked CA with nothing unknown on the tunnel. Calls fail until the CA is replaced, and the order of work is:

1. If a connect token leaked, have new connect tokens deployed.
2. Ask the engineer who runs the stack to follow "If the CA was revoked."